A client that checks whether a Claude Managed Agents session on Amazon Bedrock (beta) has a spend ceiling needs to handle three cases. The session object may contain a limit, which is the ceiling being enforced. It may contain null, or it may lack the key entirely, and both of those mean that nothing has been set. The field in question is `budget`, returned as part of `BetaManagedAgentsBedrockSession`.